A protein engineer on a shared cluster notices that she submits one job to generate backbones, waits, and then submits another very short job to assign amino acid sequences to them. Each submission pays for scheduling and image start-up again. Binder-gauntlet, in Anthropic's `anthropics/life-sciences` repository, allows two light steps that always follow each other to share one run, and it names backbone generation then sequence design as the example. The form is:

```bash
step-one && step-two
```

Here `step-one` and `step-two` are placeholders for the real command lines recorded in her `TOOLS.md`, the file that holds each tool's exact invocation. Sequence design typically takes seconds to a few minutes per batch, which makes it cheap enough to follow backbone generation within the same run. The allowance covers light steps that always come as a pair.